**Can I just point my Zoom Phone code at `call_history` instead of `call_logs` and be done?**

No. The Zoom plugin for Claude, in its phone reference, says to treat the move from `call_logs` to `call_history` as a schema migration rather than a drop-in endpoint swap. Developers commonly report missing fields afterward, and existing call analytics pipelines that break following the deprecation migration. The advice has three parts. Build a mapping layer from the legacy fields to the current call history and call element fields. Persist both the legacy IDs and the new IDs during the transition so records can be reconciled. Update any downstream reports that depended on fields that were removed.